"I'd rather not hand the install any credential that can change which certificates are trusted," says the Owner at a board-game publisher. The engineer, who is connecting a print-run MCP server to claude.ai, has no objection to the signing key sitting in the deployment.

That credential is the setup token of a Claude Enterprise MCP tunnel, whose holder can add or revoke a certificate authority (CA) on the tunnel. The stack's proxy, `mcp-proxy`, still needs a server certificate from a trusted CA, so the team chooses **your own CA**. This option fits a deployment that can't have a setup token or can't access `api.anthropic.com`.

The engineer creates the CA, and its key is in the deployment. The Owner skips creating a setup token. Had the CA key needed to stay out of the deployment, your own server certificate would have been the earlier match.